**Keeping Claude Code agent definitions in a file**

A developer who would rather store agent definitions in a JSON file than type the JSON on the command line got that option in Claude Code 2.1.281 (September 23, 2026). When Claude Code was run with `-p`, the path to that file could be given in place of inline JSON. An agent whose `prompt` was empty became acceptable in that release too. The flag that gained both abilities was `--agents`, and it continued to accept inline JSON alongside the new file path.